**Q:** How do I switch on adaptive thinking in a Messages API call from Python and show users just the answer?

**A:** Pass `thinking={"type": "adaptive"}`, then print only the text blocks:

```python
client = anthropic.Anthropic()

response = client.messages.create(
    model="claude-opus-5-6",
    max_tokens=16000,
    thinking={"type": "adaptive"},
    messages=[{"role": "user", "content": "Why does adding one month to January 31 break my script?"}],
)

for block in response.content:
    if block.type == "text":
        print(block.text)
```

That setting lets Claude Opus 5.6 decide whether to think and for how long, and it needs no token budget. It also makes the request portable among supported models: the same call works on models that think by default and on models that think only when asked. The `block.type == "text"` check keeps the loop correct whether or not the response contains a thinking block.